Marisol has just joined a private equity team as an associate, and her managing director wants a first model of a debt-funded purchase of a target company. She is browsing Anthropic's GitHub repository anthropics/financial-services, Claude for Financial Services, to see whether any of its commands covers that job.

The financial-analysis vertical plugin has one. A vertical plugin in this repository is a bundle of skills, slash commands and data connectors for one financial-services vertical. Its `/lbo` slash command carries this description:

```
description: Build an LBO model for a PE acquisition
```

LBO stands for leveraged buyout and PE for private equity, which matches her assignment. To read the definition herself, Marisol opens `plugins/vertical-plugins/financial-analysis/commands/lbo.md`. The repository's README notes that such models are draft analyst work product staged for review by a qualified professional, and that nothing in the repository is investment advice.